**Q: I published an npm server before and used `mcpName`. Now I have one on PyPI and one on NuGet. Same property somewhere in the project config, right?**

No, `mcpName` in `package.json` is the npm mechanism. For PyPI and NuGet packages, the MCP Registry's ownership-verification marker goes in the package README, as a line of the form `mcp-name: <server-name>`. For a server named `io.github.my-username/weather`, that is:

```text
mcp-name: io.github.my-username/weather
```

An HTML comment is accepted as well:

```html
<!-- mcp-name: io.github.my-username/weather -->
```

If `mcp-publisher publish` stops with "Registry validation failed for package" for either of your packages, check the README for this marker. The rest of the publishing flow is the same as for npm. Note that the MCP Registry is currently in preview.